**Unmodified upstream errors (Claude Code LLM gateway requirement)**

Returning upstream errors unmodified is a requirement for an LLM gateway serving Claude Code. Claude Code's automatic recovery matches on the wording of errors, so a gateway that wraps provider errors in its own envelope breaks that recovery. There is one exception: a wrapped error still works if the envelope's message carries one of the `capability_rejected:` tokens, which a Claude apps gateway substitutes for cloud providers' error wording.